An engineer named Daniel maintains a Claude-based assistant for an appliance maker, and much of each request's input is read from the cache. He is about to cap input for the assistant's workspace and wonders whether those cached tokens will use up the allowance.

The answer depends on which rate limiter type he picks, because the Claude API's workspace rate limits offer two input-token types that treat the cache differently:

- `input_tokens_per_minute` counts every input token, cache reads included.
- `input_tokens_per_minute_cache_aware` does not count cache reads.

Under the first type, the tokens his assistant reads from the cache draw down the limit along with all other input. Under the second, they are left out of the count. Both names are values of `WorkspaceRateLimitType`, the rate limiter type.